# Decision guide: will month-end-prep work with my systems?

The month-end-prep skill belongs to Anthropic's small-business plugin, published in the GitHub repository anthropics/knowledge-work-plugins. It reconciles a month's books and exports a close packet. What it does with a given tool depends on which case applies.

**If the tool is one of the additional mapped systems.** `reference/v2_sources.md` is the skill's mapping for Shopify, NetSuite, Xero, MYOB, Zoho Books, Ramp, Expensify, Gusto and QuickBooks Payroll. Using them means that more gets reconciled. The order of the close and the packet are unchanged.

**If the books are in NetSuite.** The skill accepts it as a ledger of record and notes that it is common among larger small businesses. The profit and loss report (P&L) and the register of the month's activity come from NetSuite reports and SuiteQL.

**If the books are in QuickBooks.** Summary fields should not be trusted. By the skill's account, the P&L summary may list zero expenses against real rows, and the accounts payable aging summary may give a negative overdue amount because vendor credits are netted into its buckets. Claude is instructed to consult `shared/quickbooks-report-traps.md` before it quotes a total from a summary object, then to total the rows or use the detail call.

**If the tool is unlisted or not connected.** The named connectors are the tested paths and do not limit what can be used. Claude is told to offer `build-connector`, which tries the connector directory first and falls back to Zapier. It never hand-builds against a raw API. Once connected, the tool works like any other optional connector, and the skill's approval gates still apply.